Two pieces of a dental supply distributor's admin app do needless work. One re-sorts the Claude Enterprise (claude.ai) roster by join date. The other loops through every member to find a person whose ID it already holds.

Both can go. In the Admin API, `GET /v1/organizations/users` returns members with the most recently added first, so the order is already right. For a known ID, `GET /v1/organizations/users/{user_id}` returns that one member directly. The Python SDK exposes both:

```python
import anthropic

client = anthropic.Anthropic()

for user in client.organization.users.list(limit=20):  # newest first
    print(f"{user.id}: {user.email} ({user.role})")

user = client.organization.users.retrieve("user_01AbCdEfGhIjKlMnOpQrSt")
print(f"role: {user.role}")
```

Both calls work with an Enterprise Admin API key that has the `read:members` scope. While iterating, the SDK fetches further pages, so `limit` sets the page size and not the total.